**Five Apple operating systems at version 27**

Five Apple operating systems, each at version 27, can run apps that call Claude through Apple's own model framework: iOS, iPadOS, macOS, visionOS and watchOS. Anthropic gave this list on June 8, 2026 for its Swift package, which adds Claude support to Apple's Foundation Models framework so that developers can call Claude for more complex workflows.